Last month Diego reviewed a Model Context Protocol (MCP) server and approved it for his support team. Today its tools take different inputs than the ones he signed off on, and he is unsure whether his approval still counts.

The MCP Security Interest Group treats this as runtime drift and post-admission change. The area covers how tool, schema or behavior changes after a server has been approved should be handled, and whether such changes count as versioning, as grounds for re-approval or as security events. The group's discussion agenda includes "Runtime drift: `list_changed` semantics after approval" with the status Open. Diego can add his experience to that discussion in the `#security-ig` channel on the MCP Contributors Discord, or propose it as a topic when the facilitators post the call for agenda ahead of the monthly call.